Kenji administers Slack for a game studio and has two requests open. The live-operations team wants Claude to read a public status page that has no login, and a lead wants Claude kept away from one particular host.

Both requests call for a domain entry in a Claude Tag bundle, the package of access that gets attached to a Slack channel. A domain entry either lets Claude reach a service that needs no credential (an allow entry) or blocks requests to a host (a block entry). He can add them through the Claude Tag API, which is in beta for Claude Enterprise organizations, with `POST /bundles/{bundle_id}/domains`.

He should tell the lead that a block entry doesn't cover every request. Claude's fetch tool and plain HTTP requests follow the environment's network access instead. An allow entry can also narrow access if the channel's environment already allows that host.